# `web_fetch` and `web_search` side by side

The two web tools in Claude Managed Agents (beta) share a setting name, `allowed_domains` (`allowedDomains` in Java and PHP, `AllowedDomains` in C# and Go), but the list does a different job on each.

| | `web_fetch` | `web_search` |
| --- | --- | --- |
| What to list | The sites the agent needs | The sites you want results from |
| Why the list matters | Any fetched URL can carry data to the site it points to, so the list is a security control | Results come only from sites you trust to be accurate, and only their page text reaches the agent |
| Limit to remember | A listed site can still receive data in a URL | The query still reaches the search provider |

## What the tools have in common

Each tool should carry an `allowed_domains` list whatever the environment type. The environment helps in one case only: with `limited` networking, its `allowed_hosts` list also restricts the web tools. An `unrestricted` environment and a self-hosted sandbox put no limit on them.

A `blocked_domains` list blocks the hosts it names and their subdomains, and no others. Web archives, caches, mirrors, and related domains that were not listed can still deliver the same content. Security therefore comes from naming trusted hosts in `allowed_domains`, not from a blocklist.

Organization settings apply to both tools as well. An administrator can turn off web search or web fetch, or restrict their domains, on the Capabilities page of the Claude Console (platform.claude.com/settings/capabilities), and those choices apply inside sessions. Calls to a tool that is turned off return an error result to the agent while the session continues. Under domain restrictions, a search result or fetched URL has to pass the organization's restrictions and the tool's own domain lists.